The brand-style skill in Anthropic's Small Business plugin records the owner's output preference, meaning the format in which deliverables arrive, verbatim as one of six values:

```
visual artifacts
docx
md
notion
canva
best for skill
```

These correspond to styled pages, Word files, Markdown files, Notion pages, Canva Docs, and letting each skill choose the format that fits its job.